**What an MCP client returns when the model wants to call a tool**

When the language model responds to a tool-enabled `sampling/createMessage` request by asking for tools, the MCP client passes the server an assistant-role result that names the `model` and sets `stopReason` to `"toolUse"`. Each wanted call appears in the `content` array with a type, an identifier, the tool's name and its input:

```json
{"type": "tool_use", "id": "call_abc123", "name": "get_weather", "input": {"city": "Paris"}}
```

This object is a `tool_use` block. It arises with clients that declared `sampling.tools`. Protocol version `2026-07-28` deprecated sampling; new implementations SHOULD NOT take it up, and existing ones SHOULD migrate to LLM provider APIs.